Kofi built a recipe helper in Python on the Claude API and gave Claude a pantry-lookup function. To keep his message list tidy, he saved only the readable sentence from each of Claude's replies. On the next call, nothing in that list showed Claude the lookup it had asked for.

Two things are at work. Claude does not store conversation history, so Kofi has to manage it himself and send it with each request. And with tool use, an assistant message can contain several blocks: a text block plus a ToolUse block that names the function and its parameters. By keeping only the text, he dropped the tool request from the history.

The fix is to preserve the entire content structure of the assistant message, every block included, by storing `response.content` whole.